A startup's technical founder builds quickly with coding assistants but rarely shows her work to the colleagues who talk to customers every day. Carl Johnson, a sales development leader at Anthropic, recommended on September 30, 2026 keeping subject matter experts (SMEs) in the development loop. He called this increasingly valuable as agent coding speeds up development cycles. While building Anthropic's buying agent, a Claude-powered chat for prospective customers, the engineers saved time by using Claude Managed Agents (beta) and Claude Code. They spent that time with the sales team, shaping a customer-centric experience. According to Johnson, the team was able to test the agent early and often, which led to quick iterations.